**Which mouse actions come with the computer toolset in the Claude Messages API?**

The `computer` toolset, identified in tool calls by `toolset_name: "computer"`, includes the mouse tools `left_click`, `left_mouse_down`, `left_mouse_up`, `middle_click`, `mouse_move` and `right_click`. A tool use block is the object that represents one call to a tool, and each of these six tools has a block type of its own. A `left_click` call is a `ComputerLeftClickToolUseBlock`, a `right_click` call is a `ComputerRightClickToolUseBlock`, and the others follow the same pattern: `ComputerLeftMouseDownToolUseBlock`, `ComputerLeftMouseUpToolUseBlock`, `ComputerMiddleClickToolUseBlock` and `ComputerMouseMoveToolUseBlock`. The `name` field of each block holds the tool's name, such as `"middle_click"`.